**Q: I assumed `"clear_at": "next_user_message"` meant the system message lasts until the human types again. My agent runs several tool calls in between. Does the reminder survive those?**

It won't last that long. In the Claude API, a user message made up of nothing but `tool_result` blocks counts as the "next user message." As soon as your loop sends back tool results, the turn-scoped system message is cleared, even though no person has written anything.

Take a reminder appended after one `tool_result` message. The model replies with another tool call, you return that result, and the reminder is now cleared. It remains in the history but renders nothing. This behavior belongs to the beta `mid-conversation-system-clear-at-2026-08-21`, which `clear_at` requires.